Self-approval is a risk that comes with the reference custom tool loop for Claude Managed Agents (beta, TypeScript). The loop decides a paused tool call by the first processed `user.tool_confirmation` event, and it doesn't check who sent that event. A script in the session can therefore approve its own call if it can use any of three credentials:

- an API key
- a Claude API access token
- a self-hosted worker's cloud credentials

The preferred defense is to keep all three out of the script's reach.